A private offer on Claude Platform on AWS applies its discount from the time the offer is accepted. Usage incurred before acceptance can't be discounted retroactively. Customers with an existing Amazon Bedrock private offer should contact their Anthropic or AWS account representative before signing up, so that the discount applies from the first request. When a move from an existing Anthropic organization involves a private offer, complete sign-up before the offer is accepted.